# Questions about loading a Claude Code plugin from a URL

**My CI publishes a `.zip` of my plugin. Can Claude Code run it directly?**

Yes. Pass the archive's address to `--plugin-url` when you start `claude` from your shell. Claude Code downloads it at startup and loads it for that session.

```bash
claude --plugin-url https://example.com/my-first-plugin.zip
```

**Is any URL acceptable?**

Use the flag only with archives that you control or trust.

**How do I load more than one archive?**

Either repeat `--plugin-url`, or put the URLs in a single quoted argument with spaces between them.

**What happens when the download fails?**

Claude Code still starts, but without that plugin. An invalid archive has the same result. In both cases a plugin load error is recorded, and you can read it by opening the `/plugin` manager and choosing the **Errors** tab.

**What are the alternatives for a single session?**

A URL is one of three ways. The second is `--plugin-dir`, which reads a directory or `.zip` archive on disk. The third is an environment variable, `CLAUDE_CODE_PLUGIN_DIRS`, for situations where you can't add a flag. It requires Claude Code v2.1.280 or later, and managed settings can turn off both it and `--plugin-dir`.

**I only want two coworkers to have the plugin. Must I host or publish it?**

No. For a few people, give them the `.zip` or the plugin's directory directly, and nothing has to be published.